A two-person team has one week to demo an agent that looks up parcel prices on regional couriers' websites for a craft-supplies shop. One of them proposes spending the first days writing the layer that controls the browser.

For the browser and computer toolsets in Anthropic's Python and TypeScript SDKs, which are in beta, the recommended first step is different: start from a provider's driver. A driver is the component that operates the browser or desktop, and with a provider's version an agent takes only a few lines of code. Browser Use, Browserbase, and E2B publish drivers for the browser toolset. Daytona and E2B publish drivers for the computer toolset.

Writing your own driver is an advanced case, meant for when no provider's driver fits. If the team reaches that point, a browser automation library such as Playwright is the way to build one.